Cutting model round trips by having Claude chain tool calls in a script is possible through one API and unavailable in another product. Managed Agents does not provide it. The Messages API does, though only for a select set of Claude models rather than the whole lineup. The capability is called programmatic tool calling, and a developer planning to use it on Claude Platform builds on the Messages API with a supported model.